`skip_final_snapshot`, the RDS setting that determines whether a last snapshot is skipped when a database is deleted, is controlled by the `deletion_protection` variable in the Claude apps gateway AWS Terraform module (anthropics/claude-code, `examples/gateway/aws/terraform`). That variable already blocks accidental deletion of RDS and the load balancer. Because one switch drives both behaviors, an RDS instance that is protected always leaves a final snapshot.

```hcl
deletion_protection = true
```